A password embedded in a corporate egress proxy URL needs protected storage when you configure Claude Code's self-hosted Agent Proxy with that URL. For a deployment in Kubernetes, keep the URL in a Secret and have the pod spec read it through `secretKeyRef`. For a systemd service on a VM, keep it in a file readable by root alone, and load that file with `EnvironmentFile=`.